Amazon Bedrock and Claude Platform on AWS (P-AWS) are separate platforms with separate feature availability. Bedrock is a third-party platform, in the same group as Google Cloud Vertex AI and Microsoft Foundry. P-AWS is operated by Anthropic and has same-day parity. The difference shows in specific features: message threads are in beta on P-AWS and not supported on Bedrock, and server-side web search is GA on P-AWS and not supported on Bedrock.